A backend developer named Tomás turned on tracing in his project's Claude Code settings, then ran a Code session in Claude Desktop on 3P (his company's third-party deployment). No OpenTelemetry traces reached the company collector. He tried his user settings next, with the same result.

The cause lies in Claude Desktop's managed configuration. His company sets `otlpEndpoint`, and once that key is set, `otlpTracesEnabled` ("Export traces", a boolean available since version 1.22209.0) alone decides whether tasks and Code sessions export traces. When it is unset or `false`, traces stay off even if a user's or a project's Claude Code settings, or managed settings, turn tracing on.

Tomás cannot fix this from his project. He asks the administrator who owns the Claude Desktop configuration to set `otlpTracesEnabled` to `true`.